**Briefing for owners: who sees project tags and how far a key reaches**

An owner of a Claude Enterprise organization who approves a project tag integration should know the reach of three things. Project tags are key-and-value labels on claude.ai projects, such as `team` set to `research`, and their Admin API endpoints are in beta for eligible organizations (`ce-project-tags-2026-10-09`).

**The labels are visible to all members.** Both the names of tag keys (the categories) and their values are open to everyone in the organization. Sensitive information has to stay out of them.

**The Enterprise Admin API key goes further than a person does.** It reads and sets project tags on private projects as well. `GET` requests need the `read:project_tags` scope, and `POST` requests need `write:project_tags`. With the read scope, this Python SDK call shows what a project carries, which is useful before a change or to confirm one afterward:

```python
import anthropic

client = anthropic.Anthropic()

project_tags = client.beta.organization.apps.projects.tags.retrieve(
    "claude_proj_01KGp4eZNug9ri4kE35RSppq"
)

for key, value in project_tags.tags.items():
    print(f"{key}: {value}")
```

The result is a `project_tags` object, the same form that comes back from setting tags. A project without any tags has `tags` equal to `{}`, so the loop prints nothing. The SDK adds the beta header.

**Bulk loading of values belongs to an owner.** A tag key can keep a list of allowed values, and the Admin API adds just one value to that list per request. To load many together, an owner imports a CSV file from the tags page at `https://claude.ai/admin-settings/tags`. Review the file first, because each value in it will be visible across the organization.